**Comparing the tool groups in Lena by Extuitive**

Lena is listed in the Claude marketplace (claude.com/marketplace/plugins/extuitive) as Extuitive's AI connector for performance marketers and creative strategists who run paid social on Meta's Facebook and Instagram. Its stated aim is to let them manage ad accounts, launch campaigns and understand their creative from one conversation. The listing gives its tools alphabetically and by name only. The table sorts them by what those names suggest.

| Group | Tools |
|---|---|
| Creating Meta objects | `create_meta_campaign`, `create_meta_adset`, `create_meta_ads`, `create_meta_adcreatives`, `create_meta_custom_audience` |
| Estimating reach | `estimate_meta_reach` |
| Uploads | `create_upload_batch`, `complete_upload`, `create_upload_share_link`, `get_upload_share_link`, `get_upload_content`, `group_aspect_ratio_variants` |
| Fetching Meta information | `get_meta_insights`, `get_meta_actions`, `get_meta_ad_config`, `get_meta_ad_identities`, `get_meta_audience` |
| Listing | `list_meta_audiences`, `list_meta_objects`, `list_ad_accounts`, `list_organization_members` |
| Other | `describe_creative`, `get_brand_research`, `contact_support` |

Several naming details are easy to get wrong. Among the creation tools, `create_meta_ads` and `create_meta_adcreatives` are plural, while `create_meta_campaign`, `create_meta_adset` and `create_meta_custom_audience` are singular. "Adset" and "adcreatives" are each written as one word.

Audiences appear in three groups: `create_meta_custom_audience`, `get_meta_audience` and `list_meta_audiences`. Share links have two tools, `create_upload_share_link` and `get_upload_share_link`. Two of the listing tools, `list_ad_accounts` and `list_organization_members`, have no `meta` in their names.